**Where do server tool failures show up?**

*I want to log it when web search has network trouble. My error handling wraps my own tool functions, and nothing from search ever passes through there.*

Look inside the tool's result block in the response. Web search is a server tool, one that Claude runs internally, so when it hits an error such as a network issue, the Claude API returns that error within the result block. You can read it there for logging.

You don't send anything to report it. `is_error` results are for client tools, which your own code runs, and you don't send them for server tools. In most cases Claude carries on after the error, either trying another approach or giving the user an explanation.